**The Claude Code base action**

The Claude Code base action is a GitHub Action that allows running Claude Code within GitHub workflows. It lives in the `base-action` directory of the anthropics/claude-code-action repository. Its README describes it as a thin wrapper that installs and runs Claude Code with the inputs a caller provides, and says it can be used to build any custom workflow on top of Claude Code. The action does not enforce any trust boundaries on its own, so the caller is responsible for ensuring the working directory and prompt are trusted.